When a page fails, a telecom team's usage tracker jumps ahead to the next one so that the run finishes on time. Its weekly totals have been low ever since this 503 started showing up:

```text
The tags of one or more sessions can't be read right now. Try again after the number of seconds in the `Retry-After` header.
```

The Claude Compliance API's local session endpoints return this `overloaded_error` when the API cannot read the tags of a local session, meaning a session run on a user's machine. Jumping ahead leaves that page's sessions uncounted.

The tracker should keep the `page` cursor exactly as it was and repeat the request with exponential backoff. The `retry-after` header sets the floor for each wait, with `backoff_seconds` as the tracker's own growing delay:

```python
wait = max(backoff_seconds, int(response.headers["retry-after"]))
```

If the error recurs across runs, contact your Anthropic representative with the `request-id` response header.